# Choosing which Browser Use Demo tests to run

The pytest suite of the Browser Use Demo (claude-quickstarts repository, by Anthropic) can be narrowed by path or by marker, a label carried by a group of tests. The choice depends on what is being checked.

**If the concern is one area of the code, select by file.** According to its README, the `tests/` directory has three test files beside `conftest.py`, which holds shared fixtures and mocks. `test_message_renderer.py` has about 300 cases for the MessageRenderer class, `test_streamlit_helpers.py` has about 150 for helper functions, and `test_integration.py` has about 50 end-to-end cases.

```bash
pytest tests/test_message_renderer.py -v
```

**If the concern is one class or one test, add `::` selectors.**

```bash
pytest tests/test_message_renderer.py::TestMessageRenderer -v
pytest tests/test_message_renderer.py::TestRenderMethod::test_render_string_message -v
```

**If the concern is how components work together, run the integration tests.** `pytest -m integration` runs only those. The file `test_integration.py` covers the whole message rendering pipeline, state initialization and persistence, event loop management with async operations, and how errors propagate across components. It also walks through the full user interaction workflow and checks deeply nested content and performance with 1000+ messages.

**If integration tests should be left out,** negate the marker and quote the expression: `pytest -m "not integration"`.

**If the concern is asynchronous code,** `pytest -m asyncio` runs the async tests.